**New GitHub token, same session (Claude Managed Agents, Ruby SDK)**

You have issued a replacement token for a repository that a session already mounts. Claude Managed Agents (beta) lets you apply it to that existing session. The repository is a session resource with its own ID, so look the ID up by listing the session's resources; `first` works when the repository comes first in the list. Hand the ID, the session's ID and the token to `client.beta.sessions.resources.update`.

```ruby
repo_resource_id = client.beta.sessions.resources.list(session.id).data.first.id

client.beta.sessions.resources.update(
  repo_resource_id,
  session_id: session.id,
  authorization_token: "ghp_your_new_github_token"
)
```